**MCP auth in Claude Code: expiring tokens and changing headers**

*I run MCP servers with Claude Code. One uses OAuth, and another needs headers whose values change. Does Claude Code wait for the token to expire, and are headers static only?*

Neither limit has held since September 2025. For OAuth, Claude Code 1.0.110 (September 10, 2025) changed MCP OAuth tokens so that they refreshed proactively, before expiration. For headers, Claude Code 1.0.119 (September 19, 2025) added support for dynamic headers for MCP (Model Context Protocol) servers through the `headersHelper` configuration. The two features came in separate releases nine days apart, so 1.0.119 was the first version to follow both. `claude --version` tells you which one you have.